An instructional coach reviews differentiated science materials that a teacher produced with Claude and notices that even the most advanced worksheet has a glossary and sentence starters. The teacher never asked for that, and the coach wants to know whether it is a mistake.

It is intended. The science reference of the `k12-lesson-differentiation` skill, in Anthropic's anthropics/k12-teacher-skills repository, lists defaults applied silently when a teacher does not specify otherwise:

- Tiers: below / at / above.
- UDL (Universal Design for Learning) features: CER (claim, evidence, reasoning) sentence supports and a vocabulary glossary in all three student worksheets, not Below only.
- Scope: the full lesson, meaning all phases plus the exit ticket or CER task.
- OpenSciEd structure: applied only if use of the OpenSciEd curriculum is confirmed, and not applied otherwise.

The glossary on the Above worksheet comes from the second default.